**`ping` events in streamed structured outputs**

`ping` events are what the Claude API sends during a long pause while it streams structured outputs, the feature that makes Claude's response follow a schema. The output itself comes in pieces, and the size of those pieces might change. Consecutive `ping` events can be 30 seconds apart. A client that reads the stream therefore needs an idle timeout longer than 30 seconds, or it may give up on a response that is still in progress.